A nightly backup assistant was found still waiting the next morning. Claude had replied that the backup was underway and ended its turn, the backup worker hung, and the program sat waiting for an outcome that never came.

The backup was an async tool call on the Claude API, meaning a custom tool call that the application answered with `"status": "running"` and planned to finish with a late result. After a response with a `stop_reason` of `end_turn`, the application is the one waiting, and there is no wait tool call to answer. It needs to set its own limit on how long to wait.

Choose a limit that exceeds the time the slowest tool takes. If the longest backup takes 20 minutes, the limit must be above that. When the limit passes, the application ends the calls that are still running.